**On by default, off by default: Zoom Client View interface switches**

Client View in the Zoom Meeting SDK for Web takes over the whole page of a web application and shows the same interface as the Zoom Web Client. The Zoom plugin's Client View skill recommends it for quick integration with the standard Zoom UI, where customization is minimal. Interface adjustments include boolean options passed to `ZoomMtg.init()`, and these divide by their default value.

Five of them start as true:

| Option | Controls |
|---|---|
| `showMeetingHeader` | Showing the meeting number and topic |
| `videoHeader` | Showing the video tile header |
| `isLockBottom` | Showing or hiding the footer |
| `videoDrag` | Dragging video tiles |
| `screenShare` | Browser URL sharing |

Ten start as false. Two of these change a behavior, and the other eight hide, skip or disable part of the interface:

| Option | Effect when true |
|---|---|
| `audioPanelAlwaysOpen` | Keeps the audio panel open |
| `showPureSharingContent` | Prevents overlays on shared content |
| `disableInvite` | Hides the invite button |
| `disableCallOut` | Hides the call out option |
| `disableRecord` | Hides the record button |
| `disableJoinAudio` | Hides the join audio option |
| `disablePreview` | Skips the audio/video preview |
| `hideShareAudioOption` | Hides the "Share tab audio" checkbox |
| `disablePictureInPicture` | Disables PiP mode |
| `disableZoomLogo` | Removes the Zoom logo (deprecated) |

With no UI options supplied, then, the meeting header is shown, video tiles can be dragged, the preview is not skipped, and the invite and record buttons are not hidden.